Priya, a backend developer, built a Python job that starts a multi-agent background run through the Claude Agent SDK. Her logs show "done" twice, and the text she saves is only a note that work has started.

Her job launches a Claude Code dynamic workflow, a JavaScript orchestration script that Claude writes and a runtime executes in the background. Launching is one turn and completing is another, so the `query()` stream yields a `ResultMessage` for each. The last one carries the final result. The fix is to overwrite the stored values on every `ResultMessage` and report only after the loop ends:

```python
info = {"result": None, "cost_usd": None}
async for msg in query(prompt=prompt, options=options):
    if isinstance(msg, ResultMessage):
        info["result"] = msg.result
        info["cost_usd"] = msg.total_cost_usd
print(info["result"], info["cost_usd"])
```